Priya runs developer tooling at a logistics startup. She keeps sending customers a zip of instructions, a server address to paste in, and a few shortcuts, and each customer sets up a different subset. She wants one thing that people add to Claude in a single step.

A Claude plugin fits this need. A plugin is a folder that packages skills, MCP connectors, commands, and agents, in any combination, so that people add them together. A skill tells Claude when and how to do a task, and a connector points Claude at a remote MCP server.

Priya's product has a remote MCP server, so she can build her plugin around it and pair it with a skill that calls its tools. A teammate whose project has no server can still build a plugin, because a plugin can contain only a skill.